A legal-name-only match on Anthropic's zero data retention (ZDR) eligibility list makes a customer ("end customer") eligible after you verify that the listed company is the one holding the agreement with you. A domain match has a similar condition: the legal name on the list must be that company, or the end customer isn't eligible through the list. When nothing matches, the list doesn't make them eligible either, but you can still apply any criteria that Anthropic approved in writing.